**Q: I assumed that if I give a LlamaIndex ReAct agent two document tools, it queries both every time unless I write routing code. Is that right?**

No, the agent picks the relevant tool itself. The Claude Cookbook's LlamaIndex ReAct agent tutorial (Python, published March 2, 2024, configured with Claude Opus 5.5) gives a `ReActAgent` two QueryEngine (RAG) tools, `lyft_10k` and `uber_10k`, each with a description of the company financials it covers. The notebook has no routing code. It then asks:

```python
response = agent.chat("What was Lyft's revenue growth in 2021?")
```

In the printed trace, the agent called only `lyft_10k`, and only once. The tool reported growth of $843.6 million, or 36%, over 2020. The agent's next thought was that it had enough information to answer without additional tools, so `uber_10k` was never called.